An account rating is more complete when it covers product, support, sentiment and goals at once and is judged by what the customer agreed to aim for. Claude Cowork covers those four areas when the prompt mentions usage, tickets, NPS and the success plan together. It can measure against the agreed goals when the success plan and the usage export are stored in the folder it reads from, its working folder.